**Canto talks a lot about agents and margins. Does its CEO put efficiency ahead of everything else?**

He says he does not. In Anthropic's "Voice of the CEO" interview, Wain Kellum, who leads the digital asset management company Canto, said the customer experience matters more than efficiency as Canto moves to an agentic operating model, meaning a business in which AI agents built on Claude carry out much of the work. His exact warning was: "If we over-optimize for efficiency at the customer's expense, we've failed." He made the point while describing what the company was still working out.